**Q: Is there an update call for adding a few more requests to a Claude Message Batch that's already running?**

There isn't. After submission, a batch on the Message Batches API can't be modified. To change it, cancel the current batch and submit a new one. In Python:

```python
import anthropic

client = anthropic.Anthropic()

message_batch = client.messages.batches.cancel(
    "msgbatch_01HkcTjaV5uDC8jWR4ZsDV8d",
)
print(message_batch)
```

Cancellation might not take effect right away. The batch's `processing_status` is `canceling` at first, and you can poll until it reaches `ended`. A canceled batch might contain partial results for requests that were processed before the cancellation, so check those before you build the replacement batch.